**Q: New here. I've been asked to "unplug" the Google Cloud bucket that holds our Claude safety data. Is that one switch?**

A: It's three steps, and doing them out of order can lose data. With Enterprise Frontier Safeguards (EFS, in beta), customer-owned storage keeps a workspace's Sealed Safety Data in your own bucket. To stop using that bucket on Google Cloud:

1. Take every workspace off the bucket.
2. Send test requests with no sensitive data from each workspace, and list the bucket until no new objects arrive.
3. Stop any pipeline from applying the Terraform setup file, talk to your Anthropic account team, and wait for confirmation that Anthropic has stopped using the bucket. Then remove only Anthropic's grants.

Before step 1, respond to each workspace's open Safety Cases and wait until they close.